Replies to her interview requests are arriving, some people want different times, others have gone silent, and a construction-software founder has lost track of who is where. Anthropic's Founder's Playbook describes handing this coordination to Claude Cowork. According to the guide, as responses come in, Claude Cowork connects to Gmail and Google Calendar via MCP to manage the thread, handle scheduling requests, and get customer interviews on the calendar. For the quiet contacts, it generates follow-up drafts on a defined cadence; the guide's example is a day-seven follow-up for people who haven't responded. Claude Cowork also updates her tracking sheet as each step completes, so that she always knows where every prospect stands in the pipeline.